**The Rate limits page in the Claude Console says "Custom tier" for our Claude Platform on AWS org. Did we get special limits without asking? How do tiers work here?**

That badge doesn't tell you which tier you are on. Every organization on Claude Platform on AWS sees **Custom tier** on the **Rate limits** page, whatever its real usage tier is.

The tiers themselves are fixed steps. Each one combines a set of rate limits with a monthly spend cap, and going up a tier raises the two together. An organization can be moved to a higher tier automatically as it accumulates a history of paid AWS Marketplace invoices.